To get a terminal readout where each Claude rate limit group appears with its model names in parentheses and its limits underneath, export an Admin API key as `ANTHROPIC_API_KEY`, the variable that both the default SDK client and the CLI read, and run a nested loop with the Anthropic Python SDK:

```python
client = anthropic.Anthropic()

for entry in client.organization.rate_limits.list():
    models = f" ({', '.join(entry.models)})" if entry.models else ""
    print(f"{entry.group.type}{models}")
    for limit in entry.limits:
        print(f"  {limit.type}: {limit.value}")
```

The `if entry.models` test leaves the label empty for groups without models. Paging is handled during iteration by `client.organization.rate_limits.list()`, the Rate Limits API's organization listing call.